The invitations for a charity gala are finished in Canva, and the event planner now has to get them out of Canva to send to a print shop. He has three questions as he works in Claude. Which formats can he choose from, how does he start, and how will he know where things stand?

The Canva connector for Claude includes three export tools, and their names line up with his questions. For the available formats there is `get-export-formats`. For exporting the design itself there is `export-design`. For checking progress there is `get-design-export-status`. Exporting is one of the four actions in the connector's summary on the Claude marketplace: "Search, create, autofill, and export Canva designs." He gets these tools by choosing "Add to Claude" on the connector's listing at claude.com/marketplace/plugins/canva-connector.